`user.interrupt` at the session level behaves as usual in Claude Managed Agents (beta) even while the advisor, a model that the primary thread consults mid-turn, is working on a consultation. It halts the entire session, which means every thread and not only the children: the primary thread stops too. The advisor thread is terminated, and its advice is never delivered. This differs from an interrupt that names the advisor thread in `session_thread_id`, after which the agent continues its turn.